**Q: I'm new to writing math items. Could you show me what "naming the property in the stem" looks like in Anthropic's k12-check-for-understanding skill?**

The skill, in the anthropics/k12-teacher-skills repository, gives a multiplication example. The stem is the question text that students read. "Which expression matches the picture?" leaves the reversed factor order open, so a choice with the two factors swapped can be defended as correct too. The repaired stem reads, "Which expression shows the number of groups times the size of each group?" That wording rules out the reversed order, which lets the swapped expression stay in the item as a distractor, an intended wrong answer. Naming the property is the first repair that the skill's Gate A lists for an item with two or more defensible choices.